**Where latency, jitter, packet loss and frame data appear in the Zoom Video SDK for Linux**

Latency, jitter and packet loss figures appear in two structs of the Linux Zoom Video SDK, under the names `latency`, `Jitter` (capital J), `packetLossAvg` and `packetLossMax`. Paired with `frequency`, they make up `ZoomVideoSDKSessionAudioStatisticInfo`. Paired with `frame_width`, `frame_height` and `fps`, they make up `ZoomVideoSDKSessionASVStatisticInfo`. The set `width`, `height`, `fps` and `bps` is used twice, once for video in `ZoomVideoSDKVideoStatisticInfo` and once for share in `ZoomVideoSDKShareStatisticInfo`.

```cpp
struct ZoomVideoSDKSessionASVStatisticInfo {
    int frame_width;
    int frame_height;
    int fps;
    int latency;
    int Jitter;
    float packetLossAvg;
    float packetLossMax;
};

struct ZoomVideoSDKShareStatisticInfo {
    int width;
    int height;
    int fps;
    int bps;
};
```